With the initialization handshake removed from the Model Context Protocol (MCP), values that it once negotiated travel with individual requests instead. Five of them are `protocolVersion`, `clientInfo`, `roots`, `logLevel` and `clientCapabilities`. The specification already permits "purpose-specific metadata" reserved by schema definitions, and SEP-2575 ("Make MCP Stateless", created 2025-06-18, Final) relies on that permission to carry them in per-request `_meta` fields, namespaced under `io.modelcontextprotocol/`. Some details changed after finalization (client identity became optional), so implementers should follow the current specification.